The **Edit cloud environment** dialog is where you allow a blocked host in one of your own Claude Code cloud environments. Open it from the cloud scheduled task's form or the environment selector. Under **Network access**, select **Limited** and enter the domain in **Allowed domains**, one per line. Check **Allow package managers** to allow the default allowlist as well, or select **Full** instead for unrestricted access. Click **Save changes**, and the next run uses the updated allowlist. Organizations with the unified HIPAA configuration applied skip these steps and follow that configuration's separate network access procedure.